`'type' => 'user.message'` identifies an event array as input from the user in Claude Managed Agents, which the PHP SDK exposes under `$client->beta`. The array has a second key, `content`, whose value is a list of blocks. A text block is itself an array with `'type' => 'text'` and a `text` string, so even a one-line prompt is nested inside a list.

```php
$message = [
    'type' => 'user.message',
    'content' => [['type' => 'text', 'text' => 'Summarize the repo README']],
];

$client->beta->sessions->events->send($session->id, events: [$message]);
```